Crunched, the AI Excel analyst for finance and consulting professionals, changed when private equity teams did their deep analysis, according to Anthropic's case study on the company. With Crunched running on Claude Opus 4.5, those teams brought full analytical rigor to early-stage deals. Before that, the case study said, such deals received deep analysis only at later stages.